**Seeing a change before it applies**

Every Monday, Ravi compares the published specification of a Stable Model Context Protocol (MCP) extension against last week's copy. He maintains a client library and fears that behavior will shift overnight.

SEP-3392, "Extension Lifecycle" (created 2026-09-25, Final), gives him a better place to look. Changes to a Stable extension take effect only with a core protocol revision, and they are visible beforehand in the extension's `draft/` directory. Ravi can watch `draft/` for upcoming changes and time his work to the next core revision.

The design rests on an existing mechanism. Every request declares its protocol revision, so tying extension changes to core revisions lets a change take effect without breaking peers on an earlier one. This applies to the Stable stage only; Experimental and Beta extensions may make breaking changes with just Extension Maintainer approval.